One sign-in already lets the developer of a greenhouse-monitoring dashboard use the rest of a Google Cloud project, so the plan is to reuse it for Claude, which will write daily crop summaries. The credentials carry over: both Claude offerings on Google Cloud use Google Cloud credentials, including Application Default Credentials.

Permission is a separate step. Access to each offering is granted on its own, through that offering's IAM roles:

- Claude Models on Google Cloud (Anthropic managed), where Anthropic operates the Claude API, uses `roles/claude.admin`, `roles/claude.user`, and `roles/claude.viewer`.
- Claude Models on Google Cloud (Google managed), where Google operates Claude models as part of Agent Platform, uses Agent Platform IAM roles.

A dashboard that calls both offerings needs a grant for each one, even though the same kind of credentials is used for both.